**Giving an uploaded file a limited lifetime in the Claude API**

A file sent to the Claude API can be set to expire anywhere from one hour to ninety days after it is uploaded. The lifetime is expressed in seconds, so the permitted range runs from 3600 through 7776000. Expiry cannot be undone, because the bytes are permanently unavailable afterward. The setting is made in the form-data body of the `POST /v1/files` (Upload File) request, through the optional parameter `expires_in_seconds`. This curl fragment asks for the ninety-day maximum:

```bash
-F 'expires_in_seconds=7776000'
```